One connection and two other components make up the Claude marketplace plugin that Markifact offers for Bing's webmaster tools. The connection is labelled Markifact and goes to `api.markifact.com`. Beside it are the components named `bing-webmaster` and `getting-started`, the former for Bing tasks and the latter for learning the plugin. Together these three items are the listed contents of Bing Webmaster Tools by Markifact.